Who performed an analysis is recorded at the level of the run in the Allotrope Simple Model (ASM), in a field named `analyst`. The Field Classification Guide of the instrument-data-to-allotrope skill (Anthropic's bio-research plugin) places that field beside three aggregates: `measurement-aggregate-document` for measurements, `processed-data-aggregate-document` for processed data and `calculated-data-aggregate-document` for calculated data. The entry that contains the analyst and all three aggregates is the `<technique>-document`.